`modelUsage[*].costBasis` reports which price table was used to compute each model's `costUSD` in the Claude Agent SDK for TypeScript. Version 0.3.246 added the field. It is given per model, on each entry of `modelUsage`, next to the cost figure that it describes, and it takes one of three values:

```ts
'list' | 'managed' | 'unknown'
```